An HR tool at a translation bureau fires a webhook whenever a linguist-engineer signs a contract. The developer wiring it up wants that person asked to join the bureau's Anthropic organization automatically, and wants the request withdrawn if the contract falls through. The accessor for existing people offers only `list`, `update` and `remove`.

Invites are their own resource in the Claude Platform Admin API, apart from members (`/v1/organizations/users`). They live at `/v1/organizations/invites` and support three operations: `create`, `list` and `delete`. In the Python SDK they are on `client.beta.organization.invites`, and in the `ant` CLI they are under `ant beta:organization:invites`.

The webhook handler calls `create` at signing and `delete` when a contract is cancelled. To review what has gone out, the developer runs:

```bash
ant beta:organization:invites list --limit 10
```

On the CLI's invite list, `--limit` caps the number of results.